Halfway through moving a dental-appointment chatbot from version 0.x to 1.x of the `anthropic` Python SDK, a contractor loses track of which files are finished and has no way to show the client that the work is complete. One artifact answers both needs: the list of search hits collected before editing begins.

At the start, the project is searched for each string that signals an affected call, such as `LegacyAPIResponse` or `max_tokens_to_sample`, and the results are saved. During the upgrade that list is the checklist of edits. At the end, the same searches are run again, and that second run is the verification.

```bash
rg -n -F "max_tokens_to_sample" src/
```

Hits classified as unrelated uses of a name stay unchanged, so they still appear in the final run. With 1.x installed, `pyright` or `mypy` output is a good cross-check.